**In TypeScript, which MCP type covers a pick-one enum whether or not it has labels?**

`SingleSelectEnumSchema`. SEP-1330, the Model Context Protocol (MCP) proposal created on 2025-08-11, defined it as a union of the two single-selection varieties:

```typescript
export type SingleSelectEnumSchema =
  UntitledSingleSelectEnumSchema | TitledSingleSelectEnumSchema;
```

Both members declare `type: "string"` and accept optional `title` and `description` fields. They differ in how the options are listed. The untitled member has `enum: string[]`, while the titled member has `oneOf`, an array of objects with `const` for the value and `title` for the display name. SEP-1330 is Final and kept as a historical record, so the current MCP specification and its changelog decide what is required now.